**Channels in Claude Code**

Channels is a feature of Claude Code, Anthropic's agentic coding tool, that pushes events from outside sources into a session. The events can come from Telegram, Discord, or iMessage, and they can also come from webhooks of your own. Channels is the best option whenever the aim is to have something from one of those sources delivered into a Claude Code session.